A contracting specialist is asked to get AI tools for his agency's staff. He assumes he may first have to arrange an agreement with a cloud hosting company, and he isn't sure whose name would be on the invoices.

For Claude for Government, Anthropic remains the contracted and billing party. As a result, agencies don't need a separate cloud-provider relationship to get started. His contract and his bills would both be with Anthropic. Since his agency is a new customer, the first step is to request access at claude.com/solutions/government. Anthropic stated these terms on July 7, 2026, when it said that Claude for Government was available in beta starting that day, with Claude Code and Claude Cowork offered in Claude for Government Desktop.